A content creator's saved library has grown cluttered. She wants to pull down her best video and clear away old drafts from the terminal.

The QuickDesign CLI's `design` commands do this. They go directly to PostgREST, the database's REST interface, with her user JWT (login token), and RLS (row-level security) scopes them to her. They require `QUICKDESIGN_SUPABASE_ANON_KEY`; a production default ships in the binary, and the variable overrides it.

`list` shows the most recent designs first and accepts `--limit`, `--offset`, `--category`, `--assets-only` and `--archived`. `get <id>` returns the full row, and `download` saves the image or video. `delete <id>` is a soft delete that sets `isArchived = true`.

```bash
quickdesign design list --archived
quickdesign design get <id>
quickdesign design download <id> -o <path>
quickdesign design delete <id>
```